Two servers, one configuration change, two different messages: that is the puzzle at a sports-statistics company. The brand-new staging console says "Last check couldn't start", while production, which reviewed sessions fine last week, shows **Failed**.

Both can have the same cause. On a self-hosted Managed Agents server, the server's own setup can stop a risk detection check, for example when `inference.provider` is `gateway`. The wording depends on history. The page says "Last check couldn't start", but if an earlier check completed, it shows **Failed** instead. The tooltip on the **Failed** label can say that the server's setup stopped the check, so it is worth reading on production.

In either case the reason is in the server log. On Docker Compose, read it with:

```bash
docker compose logs migrate cma-server
```